A developer at a real estate marketplace is labeling her reconciliation report and would like to write "all missing events detected" when a run comes back clean. That label would claim too much.

The daily Security posture check in the Claude Compliance API compares attestation activities stored in a SIEM (security information and event management store) with the endpoint's current results, and it has a blind spot. It cannot find a missing activity for an attestation that the response leaves out on an automatic control, meaning one whose status comes from an automatic check.

The reason lies in what the response shows. Either it gives no sign of such an attestation, or it gives only the `status` `failed`, which looks like the status the automatic check gives. Her report should state this limit beside a clean result.